**Which API key fits the resource you're applying?**

Start with what the Terraform configuration touches on the Claude API. Agents, vaults, skills and other Claude Managed Agents resources work with a workspace-scoped Developer API key, which the Anthropic Terraform provider can't use for anything at organization level. Workspaces, their members, external keys, OpenTelemetry destinations and organization user data sources are where the Admin API key is accepted, though it fails on Managed Agents resources. For changes to members, external keys or destinations, switch from that key to an `org:admin` token.